**`block_binding: Extra inputs are not permitted`**

A Claude API error that ends with `block_binding: Extra inputs are not permitted` has two possible meanings. Either the beta header `thinking-binding-controls-2026-08-01` didn't reach the API, which can happen when a proxy or library removes it, or thinking is off in the request. `block_binding` is the object inside `thinking` that holds `prefix_mismatch_behavior`, the setting for thinking blocks that fail the prefix check on models with preserved thinking, such as `claude-opus-5-6`. It is a different error from the one that asks for the header by name.